The log message `skipped a deployment's scheduled runs` marks runs that a self-hosted Claude Managed Agents server passed over, so search the server's log for it after downtime. A scheduled deployment starts an agent at set times, and when every server is down its missed runs aren't all replayed. On recovery only the most recent missed run starts, provided that it is less than an hour late.